**Q: There's an admin API on the same port as our token endpoint, open to internal networks. Is that relevant to the team running self-hosted Claude Managed Agents, or do they just need our URLs?**

Tell them about it. The last step of trusting a deployment for workload authorization grants, the JWTs that it signs and trades for access tokens, is a handover from you, the authorization server's administrator, to the operator.

Give them your exact issuer URL, the token endpoint, the scope names, and the client ID if you registered a client. Also say whether any service on those ports, or on the MCP server's ports, trusts the deployment's network. An admin API is exactly the kind of service to disclose.